**Q: I'm trying the custom-connector skill in Anthropic's Claude for Manufacturing plugin. Will it just drop its documents in a folder for me?**

No. The skill, part of a reference implementation in the anthropics/claude-plugins-official repository, tells Claude to print every document it produces in the reply, in full. Its reasoning is that the person reads the reply, so a document that exists only on disk "has been neither seen nor checked." An extra saved copy is fine as Word or Excel, never `.txt`, but a file cannot replace the reply. One document is handled differently: the connection plan is saved and named, and it is printed in full only when no file can be written.